Sofia sells handmade ceramics online and has just connected Claude to her customer messaging service. Facing an empty chat box, she is unsure how to phrase a first request.

The listing for the Sent connector in the Claude marketplace suggests example prompts. One combines a send with a follow-up check: it asks Claude to send a named template, `order_shipped`, to a phone number on WhatsApp, "then check if it was delivered." Another is a setup question: "What do I need to set up a 10DLC sender in the US?" 10DLC is one of the SMS number types whose sender requirements the connector checks. Sofia can adapt the first prompt with her own template name and a customer's number, keeping in mind that messages sent through Sent go to real recipients.